# How to answer a web fetch prompt in Cowork

When Claude wants to fetch a link in a Cowork task on your computer and the link needs approval, Claude Desktop shows a prompt. These steps fit the latest version of Claude Desktop. Earlier versions and cloud tasks can differ, some accounts don't have the prompt, and organizations that deploy Claude Desktop with their own model provider follow their admin's setup instead.

1. **Read the whole address.** The prompt displays it in full. An address can carry information from your task to the site, so check it before answering.
2. **Account for redirects.** The site can send Claude on to a different site, and no second prompt appears when that happens.
3. **Pick a button.**
   - **Allow once** fetches this one link.
   - **Allow all for this website** fetches this link and also later links to the same host name. Some prompts don't offer it.
   - **Deny** skips the link, and Claude carries on without the page.

The middle option has firm limits. It applies only to the current task, and it lasts only until Claude Desktop restarts. A subdomain is treated as a separate website, so approving `example.com` this way does not cover `docs.example.com`.

Organization settings can change what you see. An admin can require a prompt before each fetch, and **Allow all for this website** might then cover only the link in front of you. Some organizations don't have web fetch available at all, and there Claude fetches no links.